**The user profile in EFS: marked, approved, retired**

One workspace can carry requests from many customers, so Enterprise Frontier Safeguards (EFS) needs a way to tell them apart. The user profile supplies it. It is an API record whose ID travels with each request, and much of a platform's work in offering EFS (in beta, on select models) happens on that record.

Where customers must be eligible, the profile is the handoff point between two parties. The eligibility check takes place on the platform's own systems, and the platform records a positive result by marking the profile as eligible. Anthropic then approves or declines. A mark is therefore a step toward approval, and the decision remains with Anthropic.

That approval also gates a later step. EFS sends safety data to a bucket held by the platform or by the customer. For a customer who will hold their own bucket and key, onboarding comes first and continues up to Anthropic's approval. Setting up that bucket and key follows.

One arrangement removes the platform's checking role altogether. Anthropic may have told a platform that its customers apply directly. Such a platform performs no check and sets no mark, and platform-held storage isn't part of the arrangement, because each customer holds their own bucket and key.

The profile appears again when the relationship winds down. Ending EFS for a customer covers three actions: moving the customer's traffic, removing the eligibility mark, or deleting the user profile.